**I set `reasoning_effort` on my OpenAI SDK calls to Claude and went hunting for the reasoning text in the response. Where did it go?**

Two separate things are happening. First, `reasoning_effort` does nothing here: Anthropic's OpenAI SDK compatibility layer, which serves Claude API requests made with an OpenAI SDK, ignores that request field. Second, responses from the layer never contain Claude's thinking, even when thinking is on, as it is by default for Claude 5 and later models and Claude Mythos Preview.

If you want to read something of the reasoning, move the call to the native Claude API, which can return summarized thinking.